A finance analyst at an equipment rental business suspects that some trucks sit idle too often, while a colleague worries that a few routes see a lot of fast driving. Neither of them works with fleet software daily, and both would prefer to simply ask a question in ordinary words.

Their company keeps its fleet in MyGeotab, so the MyGeotab MCP plugin in the Claude marketplace is relevant. Its listing says the plugin can surface speeding and utilization trends, which match the colleague's worry and the analyst's suspicion. The listing also says it can "answer fleet questions in plain language, and turn insight into action as part of your AI workflow." The plugin works by bringing live MyGeotab data into Claude, where the two of them would put their questions.